Which repair comes first? A vending machine operator's engineer asks this after a connect token leaked from the Claude Enterprise MCP tunnel for its restocking data. The Owner revoked the token, compared **Certificates** with the engineer's list, and recognized every certificate and token, but found that the company's own certificate authority (CA) had been revoked.

The Owner follows the first case that applies. An unknown certificate or token would have sent the team to the compromised MCP tunnel procedure. With nothing unknown, the revoked CA case applies, and calls fail until the CA is replaced. Because a connect token leaked, new connect tokens come first: the Owner creates one under **Connect tokens** for each affected cluster or host, and the engineer deploys them. After that, the Owner asks the engineer to follow the procedure titled "If the CA was revoked."